Requests sent to Claude Models on Google Cloud (Google managed) fall outside one feature that a customer might expect to apply to them. When planning a setup of Enterprise Frontier Safeguards, the beta offering known as EFS, on Google Cloud's Agent Platform, a customer cannot count on those requests being covered by Access Transparency.